Adding to an organization's Claude API balance involves no waiting period, since credits can be used as soon as they are bought. The person making the purchase needs an Admin or Billing role in the Claude Console. After logging in, that person goes to platform.claude.com/spending/billing, which is the Billing page, where the purchase consists of entering an amount and confirming it. The control that starts the purchase is labeled "Buy credits."